**Q: We have a shared wrapper that adds randomness settings like `top_p` and `top_k` to every Claude API call. Safe to point it at Claude Haiku 5.5?**

Not as written. Those settings are sampling parameters, and on Claude Haiku 5.5 they can return an error. Three fields are affected: `temperature`, `top_p`, and `top_k`. This is a breaking change from Claude Haiku 4.5, so a wrapper that ran cleanly against the older model may produce failed requests on the new one.

The fix is to omit all three from requests to Claude Haiku 5.5. Since your wrapper adds them to every call, change it to leave the fields out of the request when the target model is Claude Haiku 5.5, and check for a default `temperature` as well as the two you named.